The Claude Managed Agents session, part of a beta feature, is a stateful resource that holds an agent's conversation history on the server. A client talks to it by sending events and receiving events, so the messages array that a Messages API loop passes back on every turn is no longer needed. A session's transcript persists until you delete it. Claude Managed Agents is not eligible for zero data retention (ZDR), with one exception: self-hosted Managed Agents under Legacy ZDR.